Amara maintains a GitHub Enterprise Server (GHES) instance behind her university's firewall. Her team has just moved its Claude Code sessions to a self-hosted environment, and she is about to delete the firewall rule that lets Anthropic's addresses in.

That rule should stay. For a self-hosted GHES instance behind a firewall, Anthropic's outbound IP addresses must be allowlisted so that Anthropic infrastructure can reach the GHES host to clone repositories and post review comments.

Running sessions in a self-hosted environment doesn't remove the need. Claude Code's Code Review connects from Anthropic's side, and so do hosted pre-session flows such as the repository picker. Amara keeps Anthropic's outbound IP addresses on the firewall allowlist so that both can still reach her GHES host.